**`/ship terms` in Claude Code**

`/ship terms`, typed while a watch runs, shows the limits on Claude. A watch is Claude's ongoing pull request work from `/ship` or `/steward`. When Claude acts without a message from you, its `gh` and `git` commands are held to a short list, and tools that the watch doesn't need are refused, such as connectors, `WebFetch` and `WebSearch`.

In a terminal session, the limits are off while Claude answers a message that you typed while it was idle. They're also off while it handles a background task's result that arrives during that time. In auto mode, Claude may then be allowed to merge.